# Decision guide: authenticating Claude Desktop on 3P to Google Cloud's Agent Platform

IT administrators can deploy Claude Desktop on 3P so that it uses Claude models on Google Cloud's Agent Platform (formerly Vertex AI). Two questions decide the authentication approach: whether users have Google identities, and whether Cloud Audit Logs must attribute activity to individual users.

**Users have Google Workspace or Cloud Identity accounts.** Choose in-app Google sign-in, configured with the `inferenceVertexOAuth*` keys. People sign in with their Google account inside the app, devices need no preparation, and audit logs identify each user.

**Users sign in through Entra ID, Okta, Ping or another identity provider (IdP), and you don't want to provision Google identities.** Choose in-app Workforce Identity sign-in (`inferenceVertexWorkforce*`). The app runs PKCE against the IdP and exchanges the resulting ID token at Google STS. Nothing is required on the device, and each user is logged as a workforce-pool principal.

**Existing tooling already obtains a bearer token that Agent Platform accepts.** Choose a credential helper (`inferenceCredentialHelper`). This executable must be present on every device. It prints a token, which the app sends as the bearer token on each inference request. Per-user audit identity depends on what the helper obtains.

**You already operate an LLM proxy.** Choose the gateway provider instead of Agent Platform. The proxy holds the Google Cloud credentials, the app authenticates only to the proxy, there is no per-device prerequisite, and per-user identity lives at your gateway.

**You are running a proof of concept or serving a single team.** A service-account key (`inferenceVertexCredentialsFile`) is the simplest start. It is not recommended for broad rollout, because the key file is a long-lived secret copied to every device and the shared service account yields no per-user identity in Cloud Audit Logs.